**Q: How many versions of the Claude API code execution tool are current, and do I need to match version to model?**

Three are current, and each one builds on the one before it:

1. `code_execution_20250825`
2. `code_execution_20260120`
3. `code_execution_20260521`

The version is the `type` in your tool definition, for example `{"type": "code_execution_20250825", "name": "code_execution"}`. Every model that supports the tool accepts all three types, so there's no model-to-version pairing to look up among them. Acceptance doesn't always mean identical features, though: on Claude Haiku 4.5, the two newer versions behave like `code_execution_20250825`.